"GitHub already has an API," Dmitri tells his teammate. "Why not have our server hit it and skip the extra layer?" The two freelancers are deciding how to give Claude access to a client's issue tracker on a tight schedule.

The extra layer under discussion is an MCP Server, a wrapper around an outside service in Model Context Protocol (MCP). The difference comes down to who writes the tool definitions. An MCP Server provides tool schemas and functions that are already defined. Calling the API directly leaves Dmitri to write those definitions himself, including a schema and a function for each of `search_issues()`, `get_issue()`, and `update_issue()`. MCP saves that implementation work. To get the saving, the freelancers make their server an MCP Client that connects to a GitHub MCP Server and use the pre-built tools it contains.